**`ports` entries stay out of an MCP tunnel's `docker-compose.yaml`**

`ports` is a Compose key that must never appear in the file for a Claude Enterprise MCP tunnel stack. The reason is `mcp-proxy`, the stack's proxy, which performs no authentication of whoever calls it. A process able to contact the proxy can therefore contact the MCP servers behind it. Two further precautions address the same exposure: no other container joins the Docker network that Compose creates for the stack, and the operator restricts who can run processes on the host.